The `timezone` field under `schedule` in the daily-brief quickstart's `deployment.md` (anthropics/claude-quickstarts, a Claude Managed Agents scheduled deployment) sets when the run fires. Its value is `America/New_York`. Telling the agent which zone to use for dates is the job of the message body, the text below the frontmatter that opens every run.

```yaml
  timezone: America/New_York # when it fires; the body tells the agent which zone to use for dates
```

The body includes this line:

```text
The reader's time zone is America/New_York. Work out every date in that zone.
```